General counsel at public and private companies share two modules, M&A and Board & Secretary, and differ in the third: Public Company for the public-company GC, Entity Management for the private-company GC. Narrower roles get one module each, M&A for in-house M&A counsel and Board & Secretary for a corporate or assistant secretary. Legal ops and solo GCs pick any combination that fits. This role-to-module mapping comes from the README of Anthropic's Corporate Counsel Plugin, `corporate-legal`.